`--profile directory` is an option of `claude plugin validate` in Claude Code v2.1.305 or later. It fails the run when the checks against Anthropic's directory find a problem that would get a plugin submission refused. Those findings come from a subset of the checks that the directory runs on a submitted plugin, and they affect the verdict line and exit code only when this option is present.

```bash
claude plugin validate ./my-plugin --profile directory
```